To see what every RBAC Role in an organization grants for a particular Connector, a caller of the Claude API sends `GET /v1/organizations/connectors/{connector_id}/rbac_roles`. The Connector itself is fetched by ID from `GET /v1/organizations/connectors/{connector_id}`. For the organization's Connectors as a list, ordered from the most recently added, the request is `GET /v1/organizations/connectors`. In the beta Organization reference these calls are named List Connector RBAC Roles, Get Connector and List Connectors.